**Which tool upgrades are universal for Claude Sonnet 5.6, and which are not**

Some tool upgrades depend on the tool version in use, and others depend on the model being replaced. An earlier computer use tool gives way to the computer use toolset in every Claude Sonnet 5.6 migration. Updating the text editor and code execution tools is required from one starting model only, as is handling the context window stop reason. That model is Claude Sonnet 4, whose steps also cover earlier Sonnet models such as Claude Sonnet 3.7.